A data engineer loads Claude Enterprise activity, chats, projects and sessions into a warehouse and wants every row labelled with a readable organization name. His first idea is a hand-kept mapping table between the identifiers in each export.

The Compliance API already supplies a shared key. The `uuid` returned by List organizations (`GET /v1/compliance/organizations`) is the canonical organization identifier. The `organization_uuid` field on Activity Feed, chat, project and session records holds the same value, so he joins those two fields directly and reads `name` from the organization record.

That `uuid` also fills the `{org_uuid}` path parameter on per-organization directory endpoints. For the organization `91012d09-e48b-438e-a489-1bebfd8fa6f9`, the user list is at `/v1/compliance/organizations/91012d09-e48b-438e-a489-1bebfd8fa6f9/users`. One dimension table keyed on `uuid` therefore serves both the joins and the follow-up requests.